**Does my code have to tell a Claude Managed Agents agent which skill to run on each request? I've been picturing a skill as a function that I trigger.**

No, your code doesn't pick a skill per request. In Claude Managed Agents (beta), a skill is a reusable, filesystem-based resource that holds domain-specific expertise: workflows, context, and best practices. Giving skills to a general-purpose agent makes it a specialist in that domain. Once the agent has a skill, it uses that skill automatically whenever the skill is relevant to the task at hand. This holds for every skill, whether Anthropic built it or you wrote it yourself. An agent that has the pre-built `docx` skill, for example, draws on it when a task involves a Word document.